**When do you have to forward a work item's secret?**

Whether you forward the per-session `secret` in self-hosted Claude Managed Agents (beta) depends on what stands between claiming work and running it. If a script or launcher of yours receives the claimed work item and then starts the worker, that code must hand the secret over. If one process does both the claiming and the running, the secret travels along without your help. Two examples of that single-process kind are the SDK's `EnvironmentWorker` started with `run()` (Go: `Run()`) and the CLI's `ant beta:worker poll` with no `--on-work` flag.